Vanta's AI remediation system, which runs on Claude, was built to answer a customer problem described by Iccha Sethi, VP of Engineering at Vanta: "Customers had failing tests and didn't know how to fix them, compromising their security and compliance postures." Writing the fix instructions by hand was not a workable answer. Compliance frameworks involve thousands of controls across multiple cloud providers, which made manual creation impractical for Vanta's team to maintain at scale.